Claude Fable 5.2 is best steered toward less thinking through its effort level. Lower the effort setting instead of adding a prompt that tells the model to think less. Anthropic tested an instruction to answer directly without deliberating, and at `medium` effort and above it did not stop Claude Fable 5.2 from thinking.